A weekly competitor summary that Claude lays out differently every Monday calls for one of Anthropic's four consistency techniques. The developer can state the exact output format, supply examples that constrain the response, ground the answers in retrieval, or begin Claude's reply for it in the `Assistant` turn. That last option is called prefilling. Claude Mythos Preview, Claude 4.6 and later models do not support it, so a project on those models works with the other three techniques.